**Shapes of the plugin `owner` field in the Plugins API**

The `owner` field of a Claude Enterprise Plugins API plugin takes one of two forms:

```json
{"type": "organization"}
```

```json
{"type": "user", "user_id": "user_..."}
```

The second form marks a plugin in a member's personal marketplace. Ownership decides two other fields. On an organization-owned plugin, `organization_installation_preference` is the organization-wide installation value, and `organization_installation_preference_inherited` tells whether that value comes from the marketplace's default. On a member-owned plugin, both fields are `null`.